**The organization label and primary version of a Google Cloud KMS key**

The organization label is required on a Google Cloud KMS key that you use as a customer-managed encryption key (CMEK) with Anthropic. It must hold your Anthropic organization ID in lowercase, and a wrong label makes verification fail. The key's primary version has a requirement of its own: it must be enabled. A disabled or destroyed key version in that position fails verification as well.